The `betas` argument of `client.beta.skills` carries beta names for Skills API features that are in beta on the Claude API. It applies to Claude SDK releases that dropped the `skills-2025-10-02` header, such as Ruby 1.67.0 and C# 12.44.0. On those releases the beta namespace returns the same shapes as `client.skills`, and it is where beta names are supplied. Some languages spell the argument differently:

```text
C#, Go:  Betas
Java:    .addBeta()
Rust:    .add_beta()
```